**Spotting repositories that differ from their GitHub organization in Claude Code Review**

After a whole GitHub organization is covered by Claude Code Review, an Owner or Claude Ship admin can still change one repository individually. For example, the organization might run reviews **Once after PR creation** while a high-traffic repository is afterward switched to **Manual (@claude review)**. To show that the repository no longer matches its organization, the **Repositories** table on claude.ai's Claude Ship page marks it **Custom**.